**Questions from Google Cloud admins about Claude Code in-app Workforce Identity sign-in**

In-app sign-in is an Enterprise Admin Console setup in which Claude Code signs developers in to the organization's cloud provider.

*Will our hooks and MCP servers run under the in-app identity?*
No. Commands, hooks and MCP servers don't use the in-app sign-in. For Google Cloud they rely on the developer's own Google Cloud credentials, if the developer has any.

*Can developers keep signing model requests with their own credentials?*
On Claude Code versions that have your in-app sign-in, this happens when the sign-in flow is `broker` and **Allow Claude Code to sign in with the browser instead of the Entra broker** is off. While **Credential kind** keeps its value, there is no other console setting that lets those credentials sign model requests.

*What about a CI runner that has to keep its own credential?*
Put the credential in that computer's managed settings, and have the same managed settings name your organization. A computer whose managed settings lack your organization's ID ignores your console completely.

*A developer signed in at our identity provider and Claude Code still failed. Why?*
If the message is `Google Cloud refused this sign-in. Ask your admin to check the Workforce Identity settings.`, the failure came at the next step: Google Cloud refused to exchange the identity provider's ID token for a Google Cloud token. On the **Connection** page, check **Workforce Identity audience** and **Workforce Identity billing project** against the workforce pool and its provider in Google Cloud. The provider in Google Cloud must also have the same client ID as **Client ID** in **Workforce Identity IdP (OIDC)**.